The check for a Security posture SIEM integration tests the loop that reads the Compliance API Activity Feed, `GET /v1/compliance/activities`. First, someone attests to a security control, meaning they record a statement about one recommended setting or practice. Next, run the read loop until it stores the resulting `org_security_control_attestation_updated` activity. Finally, run the loop once more. A working integration does not store that same activity a second time.